**Controlling what a Claude Code summary retains**

Suppose debugging finished a while ago in a Claude Code session and only some API changes still matter. An undirected summary might drop the part you care about and let Claude drift. You can say what to keep by typing it after `/compact`, the command that condenses the conversation into a summary that becomes the new context. If the current work is a `--version` flag, a directed compaction looks like this:

```
/compact Focus on the --version flag implementation
```

Prefer this form over a bare `/compact`.